**What happens, step by step, after I run `/write-query`?**

The `/write-query` skill in Anthropic's Data Analyst plugin (GitHub repository anthropics/knowledge-work-plugins) gives Claude a workflow of six steps for turning your description into SQL:

1. Understand the request.
2. Determine the SQL dialect.
3. Discover the schema, if a data warehouse is connected.
4. Write the query.
5. Present the query.
6. Offer to execute it.

Two of those steps depend on your setup. Schema discovery applies only when a data warehouse MCP server is connected, and the offer to run the query is also made when a warehouse is connected.